**Q: If I pick "Customer use" in the Verification Portal and we change our minds next month, can I flip it back?**

Not on your own: a company can't switch back from **Customer use** by itself. You still need that setting to offer Enterprise Frontier Safeguards (EFS) to customers on Claude Platform. Look at the **Enterprise Frontier Safeguards** card under **Programs** at portal.anthropic.com. It should mention your customers. When it doesn't, select **Customer use** at the point where the portal asks, and do so before accepting the terms. If the portal never presents that option, don't go further. Stop and ask your Anthropic account team.